**Questions a finance team asks about linked-customer figures in the Claude Console**

These answers cover linked billing in Claude Platform OAuth, a Beta Service whose behavior can change during the beta. An app owner creates a user profile in its own organization for each customer it links.

*Where are the numbers for each customer?*
They are on the User profiles page at platform.claude.com/customers/user-profiles. Each row shows **Requests**, **Tokens** and **Your spend** for the last 28 days. Clicking a profile opens its usage over 7, 28 or 90 days. For a list of one app's linked customers, that app's **Overview** tab also works.

*A profile shows requests and tokens, but its spend didn't move. Is something missing?*
Not necessarily. When the customer pays for a request, **Requests** and **Tokens** go up and **Your spend** stays where it was. That column counts only what the profile's requests cost our organization.

*Is Your spend net of credits?*
No. It is the cost before Anthropic applies any credits.

*Can we look up what the customer was charged?*
Not on this page, which displays neither the amount the customer paid nor the customer's rates.

*Why isn't a request from ten minutes ago counted?*
The figures refresh about once an hour, and a request can take a few hours to appear.

*Could we watch the totals and cut a customer off at a limit we pick?*
These figures shouldn't be used that way. Stopping usage at an amount is the job of the customer's own spend caps.

*Can engineering pull usage without opening the Console?*
Yes. Reading usage from a back end takes an Admin API credential.